**Confirming a plugin's script and config before an analysis**

To avoid starting an analysis with parts of the plugin missing, a Claude Code slash command can test for them first. With `allowed-tools: Bash(test:*)` in its frontmatter, it runs `test -x ${CLAUDE_PLUGIN_ROOT}/bin/analyze` for the script and `test -f ${CLAUDE_PLUGIN_ROOT}/config.json` for the config, where the variable is the plugin's absolute path. A passing check echoes ✓ and a failing one echoes ✗. The analysis runs if all checks pass; otherwise Claude reports the missing components. The command-development skill in plugin-dev calls this plugin resource validation.